Order matters each time an app runs a conversational or Outcome agent on Claude Managed Agents. The agent and environment IDs are read from config or env vars, a session (one run) is created, the event stream is opened, and only then is the kickoff sent. The loop continues until the session terminates or goes idle with a `stop_reason` that is not `requires_action`. One such reason, `budget_reached`, is not terminal, and only a budget change or removal resumes the session. In Python the session comes from `sessions.create(agent=AGENT_ID, environment_id=ENV_ID, async_tools={"type": "enabled"}, resources=[...], vault_ids=[...])`.